Ten million base input tokens and two million output tokens cost $40 at rates of $2 and $10 per million, or $60 at rates of $3 and $15. The $60 bill matches Claude Sonnet 4.6 and the retired Claude Sonnet 4.5 and Claude Sonnet 4. The $40 bill matches Claude Sonnet 5, 5.5 and 5.6. Claude Sonnet 5 keeps the lower figure: its launch pricing, first called introductory through August 31, 2026, became standard, so the September 1, 2026 increase to $3 / $15 will not happen.